**Getting a URL and scale-to-zero for an Agent SDK agent**

Suppose a Claude Agent SDK agent needs to be reachable at a URL and should scale to zero, and nobody on the team wants to manage infrastructure. Those requirements call for managed serverless hosting rather than a self-run VM or cluster. In the Claude Cookbook's May 22, 2026 hosting guide, which deploys a Python research agent, the host matched to this situation is Modal, the second of the three tiers.